Someone who wants Claude Cowork to handle one kind of work their own way can capture that way of working in a folder of files and resources. The folder acts as a playbook that can be reused: each time a matching task begins, Claude loads it and works through the job as the playbook directs. In Claude Cowork, this reusable folder is called a skill.